Why would Claude's searches run from inside code execution when the request never asked for that? On `web_search_20260209` and later versions of the Claude API web search tool, dynamic filtering (code that filters search results before they enter the context window) is the default path. The cause is `allowed_callers`, which on those versions defaults to `["code_execution_20260120"]` where the basic version uses `["direct"]`. Every version accepts the field. Setting it to `["direct"]` restores direct searches, and models without programmatic tool calling support require that value; otherwise the API returns a 400 error.